The built-in Microsoft 365 connector in Claude Desktop on third-party (3P) asks the user, by default, to confirm before a SharePoint list or page is changed or published. The Claude changelog stated this default on Dec 10, 2026, when it announced that the connector works with SharePoint lists and HTML pages. The 3P version of Claude Desktop is the one that sends model inference through a provider the organization configures.